At the very start of a streamed Claude Messages API response, before you process later events, the report on replayed thinking blocks is already available: `message_start` carries it on its `message` object. The final `message_delta` repeats it solely when a mid-stream server-side model fallback took place. Your reader should pass over entries with an unfamiliar `type` or `reason`, since new checks will bring new values. The report is the `input_transformations` array, enabled by the beta header `thinking-binding-controls-2026-08-01`.